**Checklist: planning the exit from Claude Opus 4.5 for a survey classifier**

Suppose a Python service sorts survey comments on the Claude Messages API with this call:

```python
message = anthropic.Anthropic().messages.create(
    model="claude-opus-4-5-20251101",
    max_tokens=1,
    messages=[
        {"role": "user", "content": "'Delivery was late.' (A) Praise, (B) Complaint, (C) Question"},
        {"role": "assistant", "content": "The answer is ("},
    ],
)
```

The last message is a prefill, meaning `assistant` text that Claude Opus 4.5 continues. It stops right before the letter, so the response's `text` is that letter alone, and `stop_reason` reads `max_tokens` because the limit is one token. One token suits only a one-letter answer.

- [ ] **Confirm the model's status.** Claude Opus 4.5 is deprecated on Anthropic-operated platforms, where Claude Sonnet 4.5 is already retired. Partner-operated platforms follow their own retirement schedules. After retirement on a platform, every request to that model fails there.
- [ ] **Plan to drop the prefill.** The API accepts one only on Claude 4.5 and earlier models that aren't retired. Any other model responds with a 400 error, and the recommended replacements for Opus 4.5 and Sonnet 4.5 are in that group.
- [ ] **Rewrite the request.** Remove the `assistant` message and ask in the system prompt for only the letter. That instruction doesn't guarantee how the response starts, so check the text in code.
- [ ] **Raise `max_tokens`** to cover the whole response.
- [ ] **Check data retention for the new model.** Claude Opus 5.6 and Claude Fable 5.2 require 30-day retention, though some organizations qualify for zero data retention (ZDR). With a ZDR arrangement or a cloud platform, review the model-specific requirements first, since an unmet requirement also returns a 400 error.